**My quiz grader parses a single number from Claude Opus 5.6, and once in a while the arithmetic is off. Must I let it print the working to the user?**

No. The working can happen in the model's thinking or in a tool. At `low` or `medium` effort, Claude Opus 5.6 occasionally skips steps and miscalculates when asked for only a number. If your application relies on such answers, add this to the system prompt:

```text
Before you give a number, work the calculation out step by step, in your thinking or with a tool, even when the user asks for the number only.
```

Errors fell significantly in Anthropic's testing, and output tokens rose by a very small amount. Make the system prompt change in new conversations, since editing it mid-conversation can return a 400 error.